**Comparing the `web_search` and `write` tool configs**

The `anthropic_beta_bedrock_agent` resource of the Anthropic Terraform provider describes a Managed Agents agent on Amazon Bedrock. Individual tools are configured under `tools.agent_toolset_20260401.configs`, and the `web_search` and `write` configs differ in how much they let a configuration adjust.

| Attribute | `web_search` | `write` |
|---|---|---|
| `enabled` | optional | optional |
| `permission_policy` | optional | optional |
| `allowed_domains` | optional | not offered |
| `blocked_domains` | optional | not offered |
| `user_location` | optional | not offered |

The `write` block stops at two attributes. The `web_search` block has five, because it adds two domain filters and an approximate user location to the shared pair. Neither block has a required attribute.

The shared attributes mean the same thing for both tools. `enabled` is a Boolean that sets whether the tool is enabled and available to Claude. The toolset also has a `default_config` block with its own `enabled` setting for tools in general, and the per-tool value overrides it. A configuration can therefore switch `write` off while the default leaves other tools on, or switch `web_search` on while the default is off.

`permission_policy` controls whether calls to the tool are auto-approved or require confirmation. For `web_search` the options are `always_allow`, `always_ask` and `auto`. None of the three has nested attributes, so each is written as an empty object, as in `permission_policy = { always_allow = {} }`. The policy for `write` lists the same three option names.